**Turning off memory or adding instructions for Code sessions in Claude Desktop**

To switch off Claude Code's own memory in the Code sessions that Claude Desktop runs on a computer, an admin opens **Organization settings > Products > Claude Code** in the Enterprise Admin Console and enters this JSON:

```json
{
  "autoMemoryEnabled": false
}
```

To give Claude text that it treats as instructions in the same sessions, the admin puts that text in `claudeMd` on the same page. Claude Desktop honors the two settings from version 20.24353.0, and that includes anything already saved there earlier.